**After I changed `subject_claim` to a custom claim, agent tokens from our self-hosted Claude Managed Agents server lost `actor_sub` and `actor_iss`. Bug?**

That is expected. `subject_claim`, a field of an `auth.issuers` entry for single sign-on, names the claim identifying the caller. When it names anything other than `sub` or `oid`, the field `stable_subject` applies. Its default is `false`, and with `false` the tokens issued by the server's agent identity feature omit `actor_sub` and `actor_iss`.

Setting `stable_subject: true` is your confirmation of two things about your identity provider: it never changes a person's value of that claim, and it never gives that value to someone else. The server doesn't verify either one, so confirm both with your provider before you set it.